A site reliability engineer at a streaming service reviews a rule containing custom logic and wonders what such logic may contain, and whether a colleague could have written one that simply always passes.

That logic sits in `match.condition`, shown for each federation rule by the `anthropic_federation_rules` data source of the Anthropic Terraform provider (public beta). It is a CEL expression over the JWT's claims, meant for logic that the structural fields (`audience`, `claims` and `subject_prefix`) can't express. Three limits apply. The expression must evaluate to a boolean. It may reference only the `claims` variable. A constant-true expression, such as `true`, is rejected with 400, so that shortcut is not accepted.

```hcl
data "anthropic_federation_rules" "all" {}

output "conditions" {
  value = { for r in data.anthropic_federation_rules.all.items :
    r.id => r.match.condition }
}
```